"Confirm Integration Surface" is step 1 of the Rivet SDK 5-Minute Preflight Runbook in the partner-built Zoom plugin of `anthropics/knowledge-work-plugins`. It asks for three confirmations. First, the integration should be a server-side Node.js path using `@zoom/rivet`. Second, the module boundaries should be clear among Chatbot, Team Chat, Meetings, Phone, Accounts, Users and Video SDK. Third, the developer should know whether the app needs event receiver mode, API-only mode, or both.